**Decision guide: where the data comes from and which numbers to bring**

This guide covers the performance-report skill in the Marketing plugin of Anthropic's knowledge-work-plugins GitHub repository.

*Is an analytics tool connected?*

If a marketing analytics tool is connected, the skill directs Claude first to discover the available accounts and platforms and then to pull performance data automatically. If a product analytics tool is connected, Claude is directed to pull the data automatically. If nothing is connected, Claude is directed to ask you to paste or share it, and spreadsheets, CSV data, dashboard screenshots described in text, or just the key numbers are all accepted.

*If you are supplying the data yourself, what is the report about?*

For one specific campaign, bring impressions and reach, click-through rate (CTR), conversion rate, cost per acquisition (CPA), return on ad spend (ROAS) or return on investment (ROI), and the total of conversions, signups or leads.

For the paid channel, the list starts with spend and continues with impressions and clicks, CTR, cost per click (CPC) and cost per thousand impressions (CPM), conversions and CPA, and ROAS.

For the SEO/organic channel, gather organic sessions, movement in keyword rankings, pages indexed, backlinks acquired and the top-performing pages.

When the question is how individual content pieces are doing, choose content performance. Its metrics are pageviews and unique visitors, time on page, bounce rate, social shares, conversions attributed to content, and the top and bottom performers.

A cross-channel view calls for the overall marketing report. The skill lists total leads generated, marketing qualified leads (MQLs), pipeline contribution, customer acquisition cost (CAC) and a channel-by-channel summary for it.